Suppose you have a Claude Code session open, then install a plugin in your shell using `claude plugin install`. The plugin still has to be loaded, and you have two options for that. Starting a fresh session picks it up. If you would rather keep working in the session you already have, type `/reload-plugins` there.